**Creating a Claude Managed Agents environment in Ruby, I wrote `networking:` right next to `name:`. Does it belong at the top level?**

It goes one level down, inside the `config` hash. `client.beta.environments.create` takes a `name` and a `config`. Within `config`, `type: "cloud"` selects a cloud environment, and `networking` is a nested hash with a `type` of its own:

```ruby
environment = client.beta.environments.create(
  name: "staging-env",
  config: {
    type: "cloud",
    networking: {type: "limited", allow_package_managers: true, allow_mcp_servers: true}
  }
)
```

Keep the two `type` keys apart: `"cloud"` describes the environment, while `"limited"` describes its networking. The `allow_package_managers` and `allow_mcp_servers` flags sit inside `networking`, and this example sets both to `true`.